When one team has already built an AI tool that another team is about to build, both can use the existing one if they talk first. To prevent disconnected projects among its 15,000 colleagues, Cox Communications brings people together and sends would-be builders to the team that made the thing earlier. Eric Pace, who heads AI at Cox, described the practice in his June 25, 2026 Q&A with Anthropic.